**Q: Steps to enable auto-connect for a Claude connector?**

Setup for Claude's plugin auto-connect, a beta announced November 3, 2026 for eligible Team and Enterprise plans, has two halves. In Claude, an admin goes to Organization settings > Connectors, opens the connector, chooses Set up next to Managed authorization, and picks Claude-issued. The other half happens in the connected app: someone who runs that app adds your organization's issuer URL as a trusted issuer. The second half is required, because members connect automatically at login only when the plugin's MCP server accepts Claude as a trusted issuer.